Scheduled tasks is a setting in Organization settings that applies to the new unified Claude experience, which Enterprise admins see under the name Chat and Cowork unified. Turning it off has two effects for the organization: scheduled tasks that execute remotely are disabled, and users lose the ability to create new scheduled tasks in the cloud.